**Q: I'm told I need some special admin token before I can touch the federation settings in Anthropic's API. Where does that token come from?**

The federation endpoints of Anthropic's beta Organization API, which handle federation issuers, federation rules and the workspaces of those rules, require an OAuth access token with the `org:admin` scope. You can obtain one in two ways. The first is to log in with this command:

```
ant auth login --scope org:admin
```

The second is to get the token from a workload identity federation rule, where workload identity federation is abbreviated WIF. An Admin API key is not a substitute, since these endpoints don't accept one. Anthropic's API reference points to "Manage WIF with the Admin API" for more.